**Is there any working code I can start from for verifying Claude Tag tokens? I'd prefer not to build a gateway from a blank file.**

Yes. Anthropic publishes a sample gateway for Claude Tag Federated agent access at `https://github.com/anthropics/claude-tag-wif-gateway-sample`. It's written in Python and verifies the identity token, the signed JWT that Claude presents in place of a stored credential.

The sample supports both ways of authorizing on the token's subject. It can pin subjects exactly, accepting only specific agents, or pin by organization. Exact pinning is the stronger form, while the organization form accepts every agent you have. Offline tests are included in the repository.